**Working through Claude and working in the Bubble editor**

Bubble's plugin in the Claude marketplace is for building web and native mobile apps from Claude, with database, user accounts and hosting included. A project involves two places: the Claude conversation, where Claude acts through the Bubble MCP (beta), and the Bubble editor, Bubble's visual workspace for the app.

**In the conversation.** Claude builds what the user describes, and it can also help inspect and tidy an app. A user can ask it to look up records in the app's development database or in its live database. It can also be asked to clear out workflows and fields that are no longer in use. Among the tools that Bubble lists for the MCP are `check_app_issues` and `check_node_issues`, along with `apply_changes` and `acknowledge_undo_recovery`.

**In the editor.** Every part of the app can be seen and changed visually by the user. Launch belongs here as well. Bubble's listing says that when the app is ready, the user deploys it from the editor in one click, and that publishing to the App Store and Google Play Store is done from the same place.

| Task | Where it happens |
|---|---|
| Look up development or live records | Ask Claude |
| Clear out unused workflows and fields | Ask Claude |
| See and change any part visually | Bubble editor |
| Deploy in one click | Bubble editor |
| Publish to the App Store and Google Play Store | Bubble editor |